**How to get a complete written record from Claude Opus 5.6**

Use this procedure when an application on the Claude API produces detailed documents, such as a legal review, and readers report missing points.

1. **Confirm the behavior.** Claude Opus 5.6 writes more concisely than Claude Opus 5.5, so shorter output after an upgrade is expected. Only in rare cases is the writing too terse for detailed work. Check that needed content is absent before changing anything.

2. **Add the full-detail instruction to the system prompt**, exactly as follows:

```text
Do not set yourself a word, page or item target. Keep each point tight, but never shorten the work by leaving points out: the reader uses it as the full record and will not re-read the sources, so anything omitted is lost to them. Keep any summary short and let the body run as long as the material needs.
```

   The instruction asks for tight points and a short summary, and it forbids saving space by dropping items.

3. **Start new conversations with it.** Changing the system prompt of a running conversation can produce a 400 error. For a conversation already under way, send the instruction in a new message.

4. **Plan for the expense.** Anthropic's testing found legal work more complete with this text. Responses to legal and research tasks also grew 25–35 percent in length and 15–25 percent in cost.

5. **Limit the scope.** Because of that added length and cost, the text should not be a default. If one service handles both short answers and full reviews, attach it only to the work that showed gaps.